**Are any tools protected by name out of the box when Claude's tool result clearing runs, or do I set that up?**

You set it up. The `exclude_tools` option of `clear_tool_uses_20250919` defaults to none, so no tool is exempted by name until you list it. The strategy is part of the Claude API's context editing beta (header `context-management-2025-06-27`). Give `exclude_tools` a list of tool names, and neither the tool uses nor the results of those tools are ever cleared, which preserves context that matters. In Python:

```python
context_management={
    "edits": [
        {
            "type": "clear_tool_uses_20250919",
            "exclude_tools": ["web_search"],
        }
    ]
}
```

The list takes the tool's name, `web_search`, rather than its type string `web_search_20250305`. Excluded results keep taking up context space.